Lucía supervises customer service for an online furniture shop. She has asked a developer for a tool that can create the team's shared contact directories in Zoom, view them, edit them and delete the ones nobody uses.

In Zoom Contact Center these directories are address books. The Zoom plugin in Anthropic's knowledge-work-plugins repository lists a granular OAuth scope, the permission string for an endpoint, for each operation in its granular scopes reference:

```
contact_center:read:address_book:admin        # Get an address book
contact_center:read:list_address_books:admin  # List address books
contact_center:write:address_book:admin       # Create an address book
contact_center:update:address_book:admin      # Update an address book
contact_center:delete:address_book:admin      # Delete an address book
```

Listing has its own resource, `list_address_books`, while the other four share `address_book`. Since Lucía's tool both lists and opens address books, the developer plans for both `read` scopes alongside `write`, `update` and `delete`.